**Anthropic Python SDK 0.121.0**

Version 0.121.0 of the Anthropic Python SDK, released on 2026-08-07, added API support for four features in one entry: session budgets, the advisor tool, pinned inference location, and automatic loading of skills from GitHub. The same version also added the `mid-conversation-tool-changes-2026-07-01` beta. It followed 0.120.0, dated 2026-07-24.